A home-renovation estimator has a collapsible "working notes" area above each quote. Thinking events arrive in the stream, yet the area stays blank, and the developer suspects dropped data.

The cause may be the thinking `display` setting in the Claude Messages API, which decides what streamed `thinking_delta` events hold. With `display: "omitted"`, each `thinking` block streams one or more of these events, and the `thinking` string is empty in all of them. With `display: "summarized"`, they carry a summary of the thinking, which is what the notes area needs:

```json
{"type": "content_block_delta", "index": 0, "delta": {"type": "thinking_delta", "thinking": "Let me solve this step by step..."}}
```

Under both settings, the block's last delta is a `signature_delta`, and its `signature` must stay with the block. On Claude Opus 5.6 and Claude Sonnet 5.6, a block's summary, if it gets one, arrives only after its thinking ends.